**`thread_limit_error` in workflow runs**

`thread_limit_error` is how a workflow run ends in Claude Managed Agents (beta) when its workflow asks for too many agents. A workflow is a program that an agent writes to run other agents, and it can start 1,000 agents over the run's whole life. On a request for more, the server doesn't start another agent and the run ends with this error. The limit counts agents, not threads: the server can run a failed agent again on a new thread, so a run might have more than 1,000 threads.